**Q: Claude pulls web pages in Cowork without asking me first. Can I change that myself, or does IT have to?**

Either route can work in Claude for Government. The administrator's switch is **Require approval for each fetch**, under **Integrations** on the **Config** page, and it is off by default. Turned on, it requires approval each time Claude uses web fetch in Claude Desktop or Claude Code. Turned off, fetches in Chat and Cowork run without asking, and Code sessions follow Claude Code's usual permission rules. If you run Claude Desktop 5.11492.0 or later, you can still set **Web fetch** to Always ask or Blocked for yourself while the administrator's switch is off.